**What `--force` does and doesn't do for a paused deployment**

`--force` clears the refusal that `ant apply` (`ant` CLI 1.30.0 or later) raises after a Claude API deployment is paused or unpaused. The command counts either action as an edit made outside the files, even when the pause was automatic after a failed run. The flag has two limits to remember. It overwrites any other outside changes as well, so confirm beforehand that nobody made any. It also leaves a paused deployment paused.